**I've set `platform = "bedrock"` in the Anthropic provider block. What can I actually declare now for agents and memory?**

Claude Managed Agents on Amazon Bedrock has dedicated types in the Anthropic Terraform provider (beta), and on that platform you use only the Bedrock types:

- `anthropic_beta_bedrock_agent` for agents
- `anthropic_beta_bedrock_memory_store` for memory stores
- `anthropic_beta_bedrock_memory` for memories

The similarly named `anthropic_beta_agent`, `anthropic_beta_memory_store` and `anthropic_beta_memory` are not the ones for Bedrock. Alongside `platform = "bedrock"`, the provider block needs `aws_region` and `aws_account_id`, with `organization_id` left out. Unset `AWS_BEARER_TOKEN_BEDROCK` or the provider stops, and run Terraform as an IAM role, not an IAM user.